`found` is not a promise of a full inventory. In the beta file checks of Claude Enterprise Inference hooks, this `sensitivity_labels.type` answer arrives in a file frame with a `labels` list of Microsoft Purview labels, and that list can be incomplete or have no entries at all. An AI security server that sees no blocked `label_id` hasn't learned that the upload is free of the organization's labels. When `labels` is empty, the server should apply whatever policy the organization uses for unlabeled files.